# Decision guide: who creates the certificates for a Claude Enterprise MCP tunnel

In a Claude Enterprise MCP tunnel, the deployed tunnel stack includes a proxy named `mcp-proxy`. That proxy needs a server certificate issued by a certificate authority (CA) that the tunnel trusts. There are three ways to supply it. Go through them in order and take the first that fits.

1. **Must the CA key stay out of the deployment?** Bring your own server certificate. You create a dedicated CA, and issuing and renewing the certificate is your job.
2. **Is the deployment unable to have a setup token or access to `api.anthropic.com`?** Bring your own CA. You create it, and its key is in the deployment.
3. **Does neither condition apply?** Use a setup token. The CA key is in the deployment here too.

With the third option, the stack's setup component can create both the CA and the server certificate. It then adds the CA through the tunnel certificate API, which is in beta, using a setup token from an Owner.

## What the choice means for the Owner

Tell the Owner whether you need a setup token. The first two options count as "your own certificates", and the Owner skips the setup token for them.

For the third option, the Owner opens the tunnel's page in claude.ai, goes to **Setup tokens**, clicks **Create setup token**, and enters a name. The token is displayed once. It lasts 1 day unless the Owner picks 7 days under **Expires in**. Whoever holds it can add or revoke a CA on the tunnel.

The setup token travels the same way as the tunnel's other token, the connect token that tunnel clients connect with: through the organization's secrets manager. The Owner also gives the engineer the tunnel's ID and domain.